**Sorting an admin console's calls into buckets**

Support staff at a car-rental company use an internal console that lists recent agent sessions, opens one for detail, and shows its events live. The developer is tagging each call for a request meter and hesitates over the live view. Opening a connection feels like making something new, so he tags it as a create.

In Claude Managed Agents (beta), stream requests are read endpoints, together with retrieve and list. All three console actions fall under the limit of 1,200 requests per minute for each organization. The 300-per-minute limit covers create endpoints, such as those for agents, sessions, and environments.

He retags the live view as a read and has the meter add list, retrieve, and stream requests together against 1,200. Organization-level spend limits and usage-tier rate limits also apply.